Before a person on a Claude Team or Enterprise plan can use Salesforce from Claude, their admin has to connect Salesforce for the whole organization. The person then opens Customize > Plugins, adds the plugin, and signs in using their own Salesforce account. This admin-then-user sequence is how the Salesforce in Claude plugin gets installed.